**A colleague told me `voyage-2` is one of Voyage's industry-specific models. Is that right?**

No, your colleague has it backwards. The Claude Cookbooks embeddings guide describes `voyage-2` as Voyage AI's base, generalist embedding model. Its table entry calls it the "Latest base (generalist) embedding model with the best retrieval quality." The guide also says that `voyage-2` achieves state-of-the-art performance across domains and retains high efficiency. These descriptions, including the word "latest", reflect the time the guide was written. In that guide `voyage-2` has a context length of 4000 and an embedding dimension of 1024, and it is the default value of the `model` argument when you call `embed()` in the `voyageai` Python package.